**Q: If I search Salesforce with `FIND {acme west}`, that matches either word, right? Also, do I need to worry about punctuation in the term?**

No, it requires both words. In SOSL, Salesforce's search syntax, a multi-word term such as `{acme west}` is treated as AND. Matching either word takes an explicit `OR`, as in `{acme OR apex}`.

Punctuation does matter. The salesforce-api skill in Anthropic's claude-tag-plugins repository says to escape each of these characters in the search term with a backslash (`\`):

```
? & | ! { } [ ] ( ) ^ ~ * : \ " ' + -
```

The hyphen is on that list, so a hyphenated name is written with the hyphen escaped:

```
FIND {acme\-west}
```